The prompting techniques that Anthropic documents for Claude include these six:

- clarity
- examples
- XML structuring
- role prompting
- thinking
- prompt chaining

They mark out a range and are not presented as the complete list. All prompting techniques, these six among them, are covered in "Prompting best practices," the page that Anthropic maintains as its living reference and recommends as the starting point.